Whenever is a plugin listed in the Claude marketplace on claude.com. It lets users build and manage Whenever workflow automations from Claude, which covers both creating automations and looking after them once they exist. The plugin shares its name with the Whenever workflow automations it works with, and its listing offers an "Add to Claude" link.